How far can a person get in X minutes from a given spot? Which option has the shorter real drive time? How should a trip with several stops be planned? These are the route-planning questions that users can work through in Claude, starting from anywhere, according to the Claude marketplace listing for the Mapbox connector.